**sec-default at `env.set` with no policy to read**

sec-default, the organization security mod built into Claude Code, normally pins only certain environment variables, refusing a person's plugin that sets or unsets them and leaving the rest free. When it has no policy to read, it fails closed: every variable counts as pinned at `env.set`. The `allowModsToOverrideDenyRules` option has no effect on pinning, so turning it on does not unpin any variable.